To undo a trial, an endpoint engineer pushes the old device policy to a laptop again and expects Claude Desktop to pick up its former settings. It opens with the Enterprise Admin Console's configuration anyway.

This is how the move works. Once a device with a managed profile (a macOS configuration profile, Windows registry policy, or Linux managed settings file) has moved to the console, it stays on the console's configuration at later launches, until its user signs out or switches away. Deploying the profile again doesn't move it back.

The exception is the procedure for returning a fleet to MDM. For MDM or bootstrap delivery, she deploys the earlier profile with `deploymentMode` set to `3p` and `disableDeploymentModeChooser` set to `true`, and the device returns at the app's next launch. A key that restricts the deployment mode must then stay in the profile.